Someone has asked an online retailer for everything it holds about him. The operations analyst assigned to the job has checked the main database and suspects there is more elsewhere.

Step 3 of the dsar-response skill, in the privacy-legal plugin of Anthropic's claude-for-legal repository, locates data for a Data Subject Access Request (DSAR). Claude walks the systems list in the team's practice CLAUDE.md configuration and records, for each system, whether it was queried, whether data was found and what was found. The skill's table covers the production database, analytics (e.g., Mixpanel, Amplitude), support tickets (e.g., Zendesk), CRM (e.g., Salesforce, HubSpot), email marketing (e.g., Marketo), logs, backups and third-party processors. Backups are noted as usually exempt from deletion, and processors may need to be notified for deletion. An empty or stale list gets flagged, since a complete DSAR requires knowing where to look.